# Code review: the walk loop of a Claude cost-search harness

This Python sketch drives an eval-based search over Claude model tiers (rows, with `k - 1` the tier below `k`) and effort levels (columns). The helper names belong to the harness and are not Claude API calls. `c_star` is the cost of the incumbent, the current passing cell.

```python
score = run_eval(k, e)
if score >= floor:
    incumbent, c_star = (k, e), cost(k, e)
    k -= 1
else:
    e += 1
if k < 0:
    return incumbent
```

**Direction: correct.** A pass records the incumbent and steps down a tier, and a fail steps right to higher effort. The missing guard is that once an incumbent exists, either move may enter only cells projected under `c_star`.

**Noise is ignored.** When `score` lands within the noise bar of `floor`, run the cell again. A narrow pass needs n >= 2 before `c_star` moves, and a narrow fail needs a re-test before `e` advances.

**`e += 1` is unbounded.** With an incumbent in place, cap the rightward walk at one or two notches. Quality is too weakly monotone in effort to justify more.

**Label the two prunes separately.** After a pass, drop the rest of row `k`. This rests on cost only: every cell to the right costs more, so it cannot win even if quality is non-monotonic in effort. After a fail, presume lower tiers also fail at effort `e`. That one depends on assuming quality is monotone across tiers.

**The exit test is wrong.** Return the incumbent when no unprobed cell projects under `c_star` and the extension trigger, the walk's single upward move to the tier above the grid, is quiet.